**Why a spend limit increase request can be missing from the list**

If a request that you expected does not appear when listing spend limit increase requests through the Claude API, check whether the person who submitted it is still a member. Once a requester stops being a member, their requests drop out of the results. This exclusion is part of the behavior of `GET /v1/organizations/spend_limit_increase_requests`, the endpoint called List Spend Limit Increase Requests.